**How to recalculate a workbook built with the dcf-model skill**

The dcf-model skill in Anthropic's anthropics/financial-services repository produces discounted cash flow (DCF) models in Excel and hands all spreadsheet operations to the `xlsx` skill. That skill supplies standardized formula construction rules, number formatting conventions, error checking and validation, and automated recalculation through a script named `recalc.py`. These steps apply to a standalone .xlsx file; inside a live Excel session using Office JS, no separate recalculation step is needed.

1. After creating or modifying the model, run the script with the file path and a timeout in seconds. The general form comes first, followed by an example:

```bash
python recalc.py [path_to_excel_file] [timeout_seconds]
python recalc.py AAPL_DCF_Model_2025-10-12.xlsx 30
```

2. Let it finish. The script uses LibreOffice to recalculate every formula on every sheet, and it scans all cells for #REF!, #DIV/0!, #VALUE!, #NAME?, #NULL!, #NUM! and #N/A.

3. Read the JSON result. The `status` field is either "success" or "errors_found", while `total_errors` and `total_formulas` give the counts. When errors turn up, `error_summary` lists a `count` and cell `locations` for each error type:

```json
{
  "status": "errors_found",
  "total_errors": 2,
  "total_formulas": 42,
  "error_summary": {
    "#REF!": {
      "count": 2,
      "locations": ["DCF!B25", "DCF!C25"]
    }
  }
}
```

4. Fix every reported error. In this result, that means the broken references in cells B25 and C25 of the DCF sheet.

5. Run the script again, and repeat until the status reads "success". Only then is the model delivered, since files from the dcf-model skill must meet the `xlsx` skill's requirements, which include zero formula errors and proper recalculation.